`my-agent/` is the folder that Anthropic's launch-your-agent skill for Claude Code produces while building an agent on Claude Managed Agents. It holds six things: the build sheet, the exact API payloads, a resumable launch script, an eval scaffold, an overview page, and a file named NEXT-DIRECTIONS.md. That last file lays out v1/v2 for the agent.